"Which flag switches this on?" reads a sticky note on the monitor of a museum's Go developer. Her audio guide backend should let Claude reach the collection's remote tool server, and she has filled in the address and the tool entry but left the opt-in value blank.

What she is configuring is the MCP connector, the beta Claude API feature that links a request to the tools of an MCP server. The Anthropic Go SDK has a constant for that beta: `anthropic.AnthropicBetaMCPClient2025_11_20`. It goes in the `Betas` field of `anthropic.BetaMessageNewParams`, and that field is a slice of type `[]anthropic.AnthropicBeta`.

```go
params := anthropic.BetaMessageNewParams{
    Model:     "claude-opus-5-6",
    MaxTokens: 16000,
    Betas:     []anthropic.AnthropicBeta{anthropic.AnthropicBetaMCPClient2025_11_20},
    // MCPServers, Tools and Messages follow
}
```

She sends the request with `client.Beta.Messages.New`. It still needs both `MCPServers` and a `BetaMCPToolsetParam` that names the same server.